# Self-test: inheritance of web settings in Managed Agents multiagent sessions

These exercises use Claude Managed Agents (beta, header `managed-agents-2026-04-01`). A session runs an agent called Lead. Its `subagents` setting has a `predefined_agents` list containing Scout, Reader and a `{"type": "self"}` entry.

**1. Whose domain lists bind Reader's `web_fetch` calls?**
Three sets apply simultaneously: Reader's own `allowed_domains` and `blocked_domains`, those of any agent that called Reader, and Lead's current lists as the session's agent.

**2. Scout sets `max_content_tokens`, the cap on fetched page content that `web_fetch` puts in the context, to 8000. Lead sets 4000. Which value does Scout's thread use?**
It uses 8000. This setting is not combined across agents, and a thread's own tool configuration comes first.

**3. Reader has no `user_location`, the setting that localizes `web_search` results. Where does its value come from?**
The thread takes the value from the agent that called it. If that agent supplies none, the current configuration of the session's agent applies. `max_content_tokens` follows the same order.

**4. What web settings does the `{"type": "self"}` entry have?**
None of its own. It tracks Lead's current settings.

**5. The session's tools are updated mid-session with new domain lists. When does Scout's thread feel the change, and are Scout's own lists rewritten?**
Every thread, Scout's included, applies the new lists starting with its next turn. Scout's own lists are not altered; they keep the values from Scout's definition at session creation.